**Can Claude avoid a trip through its context for each call?**

Yes. Claude can put a sequence of tool invocations into code and let that code drive them, so the individual calls no longer each pass through the context window and wait for Claude to reason before the next one starts. The code lives and runs inside the code execution container on the server side. The Claude API feature that provides this composition of calls into one script is named programmatic tool calling.